A constant such as "4000 requests per minute" compiled into a Claude API proxy is accurate only until Anthropic changes the organization's limits. After that change, the proxy works from a number that no longer matches the configured one. The fix is to treat limits as data to be fetched: the proxy loads them when it boots and refreshes them periodically while it runs. The source of those live values is the Rate Limits API, a set of Claude Admin API endpoints that report the limits configured for the organization and its workspaces.